Routes for the proxy in an Anthropic MCP tunnel are written as a flat map, with each subdomain as a key and the upstream MCP server's URL as its value. The sample configuration in the mcp-tunnels plugin looks like this:

```yaml
routes:
  echo: http://hello-mcp:9000
```

Writing the same setting as a YAML list of objects is a mistake that stops the container: mcp-proxy exits with `cannot unmarshal !!seq into map[string]string`, and the fix is to rewrite the list as a map.